For months, Dele's recipe chatbot treated every Claude reply as one string, and that was enough. After he added functions that Claude could ask his Python server to run, the history he saved started missing those requests, because his helpers kept only words.

In tool-enabled conversations with Claude on Google Cloud's Vertex AI, a single response can hold multiple blocks: text blocks with written content and tool use blocks that request a function. Helper functions that assume plain text need updating before the conversation loop, which repeats until Claude stops requesting tools, is implemented. Three changes cover it. The helpers that append user and assistant messages should accept full message objects. The function that calls Claude should take a list of tools and return the whole message. A separate helper should pull out the text blocks when something needs to be displayed.